Can ten Ruby threads share one object for their Claude API calls? They can when that object is the client, because client instances in the Anthropic Ruby SDK are threadsafe. Other SDK objects call for more care, as their classes lack locks on the underlying data structure unless otherwise specified. A process fork adds one more condition: it is safe for the instance only while no HTTP requests are in flight. The threadsafe, conditionally fork-safe class is `Anthropic::Client`.